Adam Ward, an Anthropic field marketer, recommends versioning the document that holds your instructions for Claude Code. His method is to instruct Claude to save each update as a numbered version, with a one-line note of what changed. The result, he wrote on August 24, 2026, is a record of the prompts that produced each past run. He offered the tip from his experience running a weekly personalized digest for sales reps.